**Reading a custom tool's details from Terraform**

A Terraform configuration can look up what a Claude Managed Agents agent's custom tool is called, how it is described, what input it takes and which permission policy applies to it. Those four values come back as `name` (String), `description` (String), `input_schema` (String) and `permission_policy` (nested attributes), none of which can be written.

```
tools.custom.name
tools.custom.description
tools.custom.input_schema
tools.custom.permission_policy
```

They are grouped under `tools.custom`, within the `tools` list of the `anthropic_beta_agent` data source in Anthropic's public beta provider, whose source address is `anthropics/anthropic`.